**Q: I'm reviewing an upgrade to 2.72.0 of the Anthropic Java SDK. I already know about the OpenTelemetry tracing. What else shipped in that version?**

A: Besides native OpenTelemetry tracing, version 2.72.0 of the Anthropic Java SDK, released on 2026-10-14, brought these additions:

- The client gained a `followRedirects` request option.
- Agents in Claude Managed Agents gained `execution_identity`.
- The Admin API gained telemetry destinations, and a telemetry destination test endpoint arrived in the same release.
- Spend limit lists gained the `organization_type_not_supported` error.

If your Java code needs `followRedirects` or telemetry destinations, 2.72.0 is the release that introduced them.